**Q: Are there downsides to a very high `max_wait_seconds`, like the 86400 maximum? My Claude agent waits on overnight jobs.**

One is prompt caching. With async tools on the Claude Messages API, your application holds Claude's `wait` call by leaving it unanswered, and a wait that lasts longer than the cache's lifetime loses the cache. An overnight hold deserves a comparison with the cache lifetime that you use.

`max_wait_seconds` accepts integers from `1` to `86400` and limits one wait. Your application enforces it, since the API doesn't, and Claude can call `wait` again after a wait ends. Separately, declare the `wait_20261101` tool from the first request, because adding it later changes `tools` and invalidates the prompt cache.